A ticket-booking site reaches the Claude API through an in-house HTTP client that it uses for all outside services, so the Anthropic SDK isn't involved. The team wants Claude's side of each request tied to the booking flow in its monitoring, and wonders whether that requires switching clients.

Switching isn't required. For raw HTTP or any other client, Claude API spans connect to your own OpenTelemetry trace through the request headers. A span records one operation, and the active span's trace context is what links the request to your trace. Inject that context into the headers, where it travels as `traceparent`. In Python, `TraceContextTextMapPropagator` does the injection while your span is active:

```python
import os

from opentelemetry import trace
from opentelemetry.trace.propagation.tracecontext import TraceContextTextMapPropagator

tracer = trace.get_tracer("my-service")

with tracer.start_as_current_span("suggest_seats"):
    headers = {
        "x-api-key": os.environ["ANTHROPIC_API_KEY"],
        "anthropic-version": "2026-10-21",
        "content-type": "application/json",
    }
    TraceContextTextMapPropagator().inject(headers)
    # send the request with these headers
```